The vendor-ai-review skill in Anthropic's claude-for-legal repository lists incident notification, human review rights and audit/auditability among the terms Claude checks in a vendor AI agreement. Incident notification covers how and when the customer is told if the AI system fails, is compromised or produces systematic errors affecting it. Human review rights cover whether the customer can require human review of outputs in specific cases and appeal or dispute an AI decision. The audit check looks for any audit rights, with SOC 2, third-party audits and bias testing results as the named items.